**How does the Cookbook's RAG eval decide that a retrieved chunk is "right"? I assumed it compares the text or asks Claude.**

It does neither at the retrieval stage. In the Claude Cookbook guide "Retrieval augmented generation", the Python function `evaluate_retrieval` matches chunks to ground truth by link. Each evaluation item has a `correct_chunks` list of URLs, and each retrieved chunk carries its link in metadata:

```python
retrieved_links = [
    chunk["metadata"].get("chunk_link", chunk["metadata"].get("url", ""))
    for chunk in retrieved_chunks
]
correct_links = set(item["correct_chunks"])
true_positives = len(set(retrieved_links) & correct_links)
```

The code prefers `chunk_link`, falls back to `url`, and uses an empty string if both keys are absent. True positives, meaning retrieved chunks that are actually correct, are the size of the intersection of the two sets, so the link strings have to be identical to count.